An AI application often needs to reach something outside itself, such as a file on a local disk, a company database or a calculator. An open-source standard exists for making that kind of connection between AI applications and external systems. Its name is the Model Context Protocol, usually shortened to MCP, and assistants like Claude and ChatGPT support it.